Usage credits, when turned on, pay for custom Claude for iOS widget activity once you pass your plan's usage limit. That covers new widgets, changes, answers from Claude, and the safety checks Claude can run on a widget's actions, and the spending happens even while the Claude app is closed. Auto-reload can purchase more credits if you enabled it. You can end the spending by deleting the widget and checking Scheduled for its task, or by turning off usage credits in Settings > Usage. Custom widgets, which Claude builds in a chat, are in beta on Pro, Max, and Ultra plans.